# Decision guide: which MCP group should hear your idea?

The Model Context Protocol (MCP) project has working groups and interest groups. The right one depends on how far your idea has developed.

**You have a problem but no agreed solution.** Start with an interest group, because framing a problem is normally its job. The interest groups are:

- Agents
- Authorization
- Enterprise
- Financial Services
- Scientific Computing
- Security
- Tool Annotations

**You want to build something concrete.** Go to a working group. Working groups, run by Leads, deliver Specification Enhancement Proposals (SEPs) and reference implementations, or they steward an endorsed project such as an SDK, the Registry or the Inspector. The working groups are:

- MCP Apps
- Core Primitives
- File Uploads
- Filesystems
- Governance
- Infrastructure
- Inspector V2
- Interceptors
- Progressive Disclosure
- Registry
- SDK
- Server Card
- Skills Over MCP
- Tasks and Events
- Transports

**An interest group has framed the problem and it now needs solving.** The usual next step is a working group, which solves the problem and acts as sponsor for any SEP that comes out of it. If one of the existing working groups fits, it can take the work. The interest group can also launch a new working group through the forming-a-group process.

**You are weighing how long the group will be around.** A working group such as Transports lasts until its deliverables are complete.